**Server-Sent Events (SSE) in MCP over HTTP**

Server-Sent Events, or SSE, enable server-to-client communication when the Model Context Protocol (MCP) runs over HTTP. Working with SSE in MCP brings in two related topics: session management and dual-connection architectures. The Claude Academy course "Model Context Protocol: Advanced topics" explains how SSE and these topics fit together.